**How the Python MCP weather tutorial represents a forecast**

One stretch of a forecast, such as Tonight or Tuesday, needs a label, an integer temperature, a unit (F or C), a wind speed, a wind direction and a prose description. The Python Model Context Protocol (MCP) weather server tutorial (SDK 2.4.0 or higher) stores these in the fields `name`, `temperature`, `temperature_unit`, `wind_speed`, `wind_direction` and `detailed_forecast` of a Pydantic model called `Period`, each declared with `Field(description=...)`. A list of periods, together with the coordinates they apply to, makes up the `Forecast` model.

```python
class Forecast(BaseModel):
    """The forecast for a location."""

    latitude: float = Field(description="Latitude the forecast is for")
    longitude: float = Field(description="Longitude the forecast is for")
    periods: list[Period] = Field(description="The forecast periods, soonest first")
```